**I'm filling in the Anthropic federation rule and it wants a `subject_prefix`. Where does that value come from in a SPIRE setup?**

It comes from the workload's SPIRE registration entry. That entry maps runtime selectors (attributes such as a Kubernetes namespace and service account) to a SPIFFE ID, the workload's identity URI in the form `spiffe://<trust-domain>/<path>`.

Every workload that calls the Claude API through SPIRE-based Workload Identity Federation needs such an entry. If yours is already registered, note its SPIFFE ID, for example `spiffe://prod.example.com/ns/inference/sa/worker`, and use that in the federation rule's `subject_prefix`. If it isn't registered yet, create the entry in SPIRE first and then use the SPIFFE ID you assigned there.